An advisor chooses a portfolio she saved in the spring for her review prep, then remembers it left out the client's inherited account. She wonders whether it will be updated and whether the gap will show.

Under the `/pre-meeting` skill in Anthropic's Claude for Financial Advisors plugin, Claude first reads the chosen portfolio by its id, so the document can say what it holds and as of when. It analyzes the holdings exactly as they stand and does not re-key today's positions into it, which would overwrite the artifact. The analytics are cited to that portfolio and its date, and Portfolio Review names it.

The gap does show. The "figures computed on" note names every account and position the saved portfolio leaves out, including positions excluded when it was built, so it adds up to the household total. The stress test carries the same caveat.